**No deploy on our side, yet our Claude Fable 5.1 agent began throwing 400s about thinking blocks. How can unchanged code start failing?**

Most likely the harness has been editing history all along with `prefix_mismatch_behavior` unset. That field controls the handling of replayed `thinking` blocks whose preceding conversation changed. On any model other than Claude Opus 5.6, Claude Sonnet 5.6, Claude Fable 5.2, Claude Mythos 5.2 and Claude Mythos 5.1, a request with it unset might or might not get the 400. Claude Fable 5.1 is outside that list, so edits can go unnoticed and later fail. On Bedrock and Vertex, the 400 applies to accounts and projects that first used Claude there on or after August 31, 2026.

Fix the edits, or set the field explicitly.